**Worked example: formatting every file Claude Code touches**

A developer is tired of running Prettier by hand each time Claude writes a file. Claude Code's PostToolUse hook fits the job, because it fires immediately after a tool completes successfully. Anthropic's December 11, 2025 article on configuring hooks gives this configuration, which goes in a settings file:

```json
{
  "hooks": {
    "PostToolUse": [
      {
        "matcher": "Write|Edit",
        "hooks": [
          {
            "type": "command",
            "command": "prettier --write \"$CLAUDE_TOOL_INPUT_FILE_PATH\""
          }
        ]
      }
    ]
  }
}
```

Reading from the outside in, the top-level `"hooks"` object is keyed by event name, here `"PostToolUse"`. That event holds an array of entries. The `"matcher"` decides which tools trigger the entry, and the pipe in `"Write|Edit"` means both the Write tool and the Edit tool do. The inner `"hooks"` array contains the item to run, with `"type": "command"` and the Prettier command itself.

When the hook runs, it does so in the developer's local environment with the developer's user permissions. Like any Claude Code hook, it receives information about the triggering event via stdin and communicates back through exit codes and stdout, so Claude Code itself needs no modification. For PostToolUse, that information describes what happened, including the tool output.

The same event serves other purposes that the article suggests: running Black or gofmt after every file write, logging all file modifications to an audit trail, triggering linters and showing warnings after code changes, and sending notifications when certain operations complete.